**What happens to a live plugin when its update fails**

A plugin bundle that is already live in the Claude directory keeps its live version even if a later version doesn't pass. The developer follows the later version on the card under the plugin's status in the developer portal, where it may be described as in a scan, with a reviewer, or not passing. Only a newer version that needs changes calls for action. The status for a plugin with a live version is **Published**.